**Worked example: making sure the right user finishes an MCP URL elicitation**

A Model Context Protocol (MCP) server needs access to a user's GitHub repositories. It uses URL mode elicitation, introduced by SEP-1036 (created 2025-07-22), to send the user to an authorization page in the browser. That proposal is Final and preserved as the design was accepted, so the current specification has the authoritative requirements.

Suppose Ana starts the request and the link ends up being opened by Ben. The server must verify that the person completing the elicitation is the person who initiated it, and three duties follow.

1. The server binds the elicitation's state to Ana's authenticated user session.
2. It verifies user identity at the beginning of the flow and again at the end, where Ben does not match.
3. It does not base that verification on untrusted input from the client, such as a name that the user typed.

The server must also implement appropriate rate limiting.

These duties come from the proposal's trust boundaries. The MCP client never sees the sensitive data that the server obtains through URL elicitation, the third-party service deals directly with the user in a secure browser context, and the server must verify identity independently.

When Ben's attempt is refused, the recommendations for both servers and clients apply: record the security event in an audit log and give a clear error message. Both should also have timeout mechanisms for elicitation requests.

MCP authorization between Ana's client and the server is unaffected. The flow works within that existing framework, follows the Security Best Practices on token handling, and keeps server-to-third-party authorization a separate concern.